Sankey Diagram Maker, the Pagespool plugin that turns numbers given to Claude into Sankey diagrams, carries the Verified developer tier in the Claude marketplace. According to the marketplace, Verified plugins come from developers whose identity Anthropic has verified. The tier shown on this listing is therefore a statement about the identity of the developer, which for this plugin is Pagespool.